**The advisor call: a `server_tool_use` block with empty `input`**

`server_tool_use` is the block type that an executor model emits to invoke the advisor tool (Claude Messages API, beta). Its `name` is `"advisor"` and its `input` is empty. The executor, the model performing the task, decides when to make this call, exactly as it would for any other tool in the `tools` array. All the block conveys is timing. The server supplies the context that the advisor model reads.